**The Enable group mapping table in Claude Enterprise**

The Enable group mapping table is part of the SCIM directory sync settings in Claude Enterprise. Its location is Organization settings → Organization and access → User provisioning → SCIM directory sync. For the migration from Standard and Premium seats to Claude Enterprise seats, admins of orgs that provision users through SCIM should make sure the table lists every group that needs seats under the new consumption model.